Omitting `default_config` from an `agent_toolset_20260401` entry is valid in Claude Managed Agents (beta), because the field is optional. The agent toolset is then enabled under the default permission policy, `always_allow`, and its calls run without a check. In Python the bare entry looks like this:

```python
tools=[{"type": "agent_toolset_20260401"}]
```

Amazon Bedrock is the exception: a toolset sent there with no policy gets `auto`, or `always_ask` where `auto` isn't available.